BoardWise, Courtroom5, Descrybe and Free Law Project are the four organizations in the public service group of MCP connectors that Anthropic introduced in its "Claude for the legal industry" release. An MCP connector links Claude to outside software, and these four were among the 20+ new connectors announced for legal work. Anthropic said that free and low-cost tools from all four organizations are available to Claude users by way of these connectors.